**Worked example: a cited market report with Tavily**

Suppose a product manager using Claude Code wants an overview of AI code editors, with references that colleagues can check. The Tavily plugin, a set of web search, extraction, crawling and research skills, is installed and ready.

She begins by asking Claude to search the web for recent coverage. Tavily's marketplace listing says that such a request makes Claude use Tavily automatically, so she does not need to name the plugin.

Several listed features bear on this first pass. Queries can be specialized by topic, and the three topics are general, news and finance; news suits a look at recent announcements. Time-range filtering can confine results to a period, and domain filtering can limit them by site. The plugin also offers multiple search depths, running from ultra-fast to advanced.

One result looks worth reading in full, so she supplies its address with another prompt from the listing: "extract the content from this URL".

For the report itself she uses the listing's own example wording:

"research the competitive landscape for AI code editors and cite your sources"

This is a job for the plugin's AI-powered research, which synthesizes multiple sources into a cited report. The last decision is how those citations should look. Four formats are available (numbered, MLA, APA and Chicago), and she picks APA because her team already uses it.